An estimator at a machine shop is pricing a customer's job that needs black oxide done outside the plant. The buyer asked finishers for prices because of that job and has now picked one. The estimator wants the winning price to reach the cost sheet and asks how it gets there.

In the Claude for Manufacturing plugin, the `supplier-quote-request` skill covers this handoff. When a sourcing event was triggered by a quote, marked `triggered_by.kind: quote`, the awarded bid flows to the `quote-build` skill as a sourced outside-processing line. The skill tells Claude to emit that line beside the selection record, which is the record of the buyer's stated decision, and to write it in the shape the cost buildup reads. The trigger is the condition: this flow applies to events that a quote started.